**Q: Moving the Claude Office add-in to a new hostname. What happens to existing history?**

Users will see an empty history. The add-in's storage is tied to the origin it is served from, meaning `scheme://host:port`, and a new host is a new origin with a new, empty storage bucket. Switching `https` to `http` or using a different port has the same effect. The old bucket still exists on the machine, but nothing reads it.

That differs from real loss. According to the `claude-for-msft-365-install` plugin's export guidance, rebuilding the machine or wiping the browser profile removes the data, and Anthropic cannot restore it.